Berth assignments at a marina are posted back to an agent. The developer wants brief outages ridden out, a revoked key noticed loudly, and replies to an archived session abandoned.

The `send` helper in the TypeScript reference custom tool loop for Claude Managed Agents sorts failures into those three groups. It wraps `sessions.events.send`, where `sessions` is `client.withOptions({ maxRetries: 10 }).beta.sessions`, in an endless loop with this handler:

```typescript
if (signal.aborted || !(error instanceof Anthropic.APIError)) throw error;
const status = error.status ?? 500;
if (status === 401 || status === 403) throw error;
if (status < 500 && ![408, 409, 429].includes(status)) {
  console.log(`Send refused, so dropping it: ${error}`);
  return;
}
console.log(`Send failed, retrying in 10 seconds: ${error}`);
await sleep(10_000, undefined, { signal });
```

Statuses 408, 409, 429, 5xx and a missing status retry every 10 seconds without limit. Aborts, non-API errors, 401 and 403 throw. Other statuses below 500 are logged and the event is dropped.